**I figured Claude's Messages API fingerprints all my traffic in the background, so any response ID should work for cache diagnostics. Wrong?**

Wrong, because the feature is opt-in per request. The API stores a fingerprint (hashes and token-count estimates used to compare requests) only when the request contains the `diagnostics` object. Omit the object and nothing is stored for that call.

```python
import anthropic

client = anthropic.Anthropic()

response = client.beta.messages.create(
    model="claude-opus-5-6",
    max_tokens=1024,
    cache_control={"type": "ephemeral"},
    messages=[{"role": "user", "content": "Summarize section 1."}],
    diagnostics={"previous_message_id": None},
)
```

This Python call opts in, so its fingerprint is keyed by `response.id`. That fingerprint is scoped to your organization and workspace and expires after a short period. Send the object on every turn, or the next turn's lookup returns `previous_message_not_found`.